**Q: How do I get an `ICustomizedUIMgr` in the Zoom Meeting SDK for Windows, and which headers do I include?**

The Custom UI manager comes from a global SDK function, `CreateCustomizedUIMgr`, which fills in a pointer that you pass by address. Calling `SetEvent` on the manager with a listener then registers for destroy notifications. All four Custom UI headers live in the `customized_ui/` folder. The Custom UI example in the Zoom plugin, part of Anthropic's knowledge-work-plugins repository, does it this way:

```cpp
#include <customized_ui/zoom_customized_ui.h>
#include <customized_ui/customized_ui_mgr.h>
#include <customized_ui/customized_video_container.h>
#include <customized_ui/customized_share_render.h>

ICustomizedUIMgr* pCustomUIMgr = nullptr;
SDKError err = CreateCustomizedUIMgr(&pCustomUIMgr);

pCustomUIMgr->SetEvent(&myUIMgrEventListener);
```

`CreateCustomizedUIMgr()` itself is declared in `zoom_customized_ui.h`. The example runs this step when `onMeetingStatusChanged` reports `MEETING_STATUS_CONNECTING`.